Whether a model can work inside the workflows people already live in, or instead adds another context switch, is the question Blank Metal keeps asking. Chief Revenue Officer Elli Rader pointed to features that answered it for her firm: add-ins for Excel and PowerPoint that reach people in familiar tools, skills for packaging solutions and sharing them across an organization, and Salesforce, Slack and M365 connectors that place Claude in real business workflows. On those grounds she described Claude Cowork as a workspace rather than only a chat window.